Connector gates in Anthropic's Small Business plugin are the requirements a skill's connected path must meet, and they are written as categories, not vendors. A ledger is any of MYOB, NetSuite, QuickBooks, Xero or Zoho Books. A payments connector is any of PayPal, Square or Stripe. A CRM is any of HubSpot, Monday.com, Salesforce or Zoho CRM. A storefront is Shopify or Square, the connectors that hold orders and stock. No vendor ranks above another.